Every Friday, a developer at a 3D printer maker swaps sample tickets in and out of the sorting prompt by hand, guessing which ones next week's customers will resemble. Requests range from jammed nozzles to firmware errors to missing spools, and the prompt sent to `claude-haiku-5-5` through the Claude API never covers them all.

Relying on examples is sound, since they are the most effective way to improve Claude's ticket classification performance. The trouble is that highly variable support requests make it hard to include enough of them in a single prompt.

A vector database, used here to run similarity searches, replaces the guessing. Keep the examples as a dataset, search it for each incoming ticket, and retrieve the most relevant ones for that ticket's prompt. Anthropic's classification recipe details the approach: https://platform.claude.com/cookbook/capabilities-classification-guide.